The MCP tunnel token is a secret that authenticates the outbound tunnel connection. For that reason, the `/create-docker-mcp-tunnel` command in the mcp-tunnels plugin tells Claude to ask the user only for the tunnel's Domain and not to have the token pasted into the chat. The user has two other ways to supply it: paste it into the `.env` file in the deployment directory, or export it in the shell that will run Compose:

```bash
export TUNNEL_TOKEN='eyJ...'
```